`claude-mythos-5-2` is the model ID that selects Claude Mythos 5.2, a model limited to verified organizations. Four platforms use this exact string: the Claude API, Microsoft Foundry, Claude Models on Google Cloud (Google managed) and Claude Models on Google Cloud (Anthropic managed). Amazon Bedrock (bedrock-runtime) is the exception, since its ID carries the prefix `global.anthropic.`.

```text
Claude API, Microsoft Foundry, Google Cloud (both):  claude-mythos-5-2
Amazon Bedrock (bedrock-runtime):                    global.anthropic.claude-mythos-5-2
```